You can edit a plugin's settings in the Claude Code VS Code extension without retyping a stored secret: a blank field preserves the earlier value, which is marked **(unchanged)**, and sensitive text is masked. Saving makes the open sessions reload their plugins and puts the message **Restart Claude to apply plugin changes** in the plugins dialog. This is how the form opened by **Configure options** on a plugin's row behaves.